At run time, an application that lets Claude on Amazon Bedrock reach external data moves through its code in a set sequence. First comes the JSON schema sent with the request, second the ToolUse part as Claude asks for data, third the tool function that the developer's server runs to fetch it, and fourth the ToolResult part. This is the execution order of the tool use components in Claude Academy's Claude with Amazon Bedrock course. It is not the writing order, since the tool function is often written first.